Priya administers Claude for a logistics company on Claude Enterprise. A colleague has pasted a role identifier into a ticket and asked what it refers to, and she wants to look up that one role directly.

The Claude API has an endpoint for this, called Get RBAC Role. RBAC stands for role-based access control. The endpoint retrieves a single RBAC Role by its ID with this request:

```
GET /v1/organizations/rbac_roles/{rbac_role_id}
```

Priya puts the identifier from the ticket in place of `{rbac_role_id}`, and the response describes that role.

One condition decides whether she can use it at all. The endpoint is part of the RBAC Roles API, which is available to Claude Enterprise organizations only. Her company qualifies, but an organization of another kind cannot use the API. The endpoint sits among the beta organization endpoints of the Claude API.